**Tracing who prompted a post from Claude**

People who see a message from Claude appear in their Slack channel can tell who is behind it from the text underneath. "Sent by Claude, approved by @jordan" means the request came from a DM and Jordan approved the post. "Sent by Claude in #team-eng on behalf of @jordan" means it came from a thread, links to that thread, and identifies Jordan as the last person to address Claude in it. Claude Tag adds this attribution line whenever it posts outside the asking conversation.